**Iterating on a program toolkit with Claude**

Iteration means reviewing the Excel program toolkit that Claude produced and then asking for changes to specific elements. Each round of feedback produces more sophisticated results, so the first draft should not be accepted as final. Example requests include "Make the logic model more visual with icons," "Tighten the resource budget categories," and "Create dropdown filters on the evaluation framework."